**Q: In my Claude Code hook for `WebSearch`, I treat a missing `mode` as `"standard"`, since that sounds like the default. Correct?**

That's backwards. A `WebSearch` call without `mode` runs the full search, the same kind that `"extended"` requests. The field is an optional string in the hook's `tool_input` that names the search type: `"standard"` requests a lighter search, and `"extended"` requests the full one. It requires Claude Code v2.1.282 or later, and some sessions don't send it at all, so your hook has to handle its absence.

In a Python command hook, which reads its JSON input from stdin:

```python
import json, sys

data = json.load(sys.stdin)
is_full_search = data["tool_input"].get("mode", "extended") == "extended"
```